**Push first, then restart**

Sessions should push their work before an operator restarts the rest of a Claude Code self-hosted fleet for the move of auto mode's checks to the server. The same push opens the recovery path when sessions break: push, revert the update's changes, then restart once the runner is idle, or use a newly started runner if it's on-demand. That way back closes on February 16, 2027. Team and Enterprise plans get self-hosted environments as a public beta.